**Where do the name and MIME type of an upload get set?**

*I'm new to the Anthropic Java SDK, so forgive me if this is obvious. I have a stream holding a PDF. How do I say what it's called and what kind of content it is?*

Set both on a `MultipartField`, the class in `com.anthropic.core` through which the SDK's methods accept files. Start with `MultipartField.<InputStream>builder()`. Give it the stream with `.value(...)`, the name with `.filename(...)` and the type with `.contentType(...)`. Then pass the built field to `FileUploadParams.builder().file(...)`.

```java
FileUploadParams params = FileUploadParams.builder()
    .file(
        MultipartField.<InputStream>builder()
            .value(pdfStream)
            .filename("document.pdf")
            .contentType("application/pdf")
            .build()
    )
    .build();
```

`pdfStream` stands for your `InputStream`. Send the file with `client.files().upload(params)`.